**Which seat types the Tier dropdown lists**

The Tier dropdown in Organization settings > Members only shows seat types that a legacy seat-based Claude Enterprise plan already owns. If the plan has no seats of a given type, Standard or Premium, one has to be purchased first. If the plan includes Premium seats but all of them are assigned, reassigning another user to Premium prompts the purchase of an additional seat. Among the built-in roles, only Owners and Primary Owners can purchase seats, and members with a custom role whose Billing permission is set to "Can manage" can also do so.